A tech lead reviewing a pull request sees that a teammate's in-app help screen, built on Zoom Contact Center, never reacts when opened, and she wants concrete changes to request. The Zoom plugin, a partner-built Claude plugin in anthropics/knowledge-work-plugins, lists three actions in its Contact Center troubleshooting guide for a native service that does not respond. Move SDK initialization earlier in the app lifecycle, since late init is a likely cause. Validate the item/channel pairing, because a wrong channel item, an `entryId` versus `apiKey` mismatch, can produce the same symptom. Register listeners before calling `fetchUI`, as listeners or delegates attached after service start are the third likely cause. Her review comments follow that numbered order: init timing, pairing, then listener registration ahead of `fetchUI`.